**Q: Our brand material is spread over a bunch of tools. Where does the Brand Voice plugin for Claude actually look, and what does it do with what it finds?**

According to its Claude marketplace listing, the Brand Voice plugin searches across Notion, Google Drive, Confluence, Gong, Slack and meeting transcripts. From those places it distills the strongest brand signals into a single source of truth. It then applies those signals to every piece of AI-generated content. The listing also claims that the more a team creates with Claude, the more consistent its brand becomes.